A bookkeeper's nephew, Tomás, is setting up an agent that reconciles invoices. It should not pull pages from the internet, and on reflection he would like it to do little more than read and search files. How does he take abilities away?

In Claude Managed Agents, every tool in the prebuilt agent toolset (`agent_toolset_20260401`) starts on, and there are two ways to narrow it. To switch off one tool and keep the rest, he adds an entry to `configs`:

```
configs:[{"name":"web_fetch","enabled":false}]
```

To build an allow-list, he turns everything off by default and then enables each wanted tool individually:

```
default_config:{"enabled":false}
configs:[{"name":"read","enabled":true},{"name":"grep","enabled":true}]
```

The first form suits removing a tool or two. The second suits Tomás's stricter plan, since only tools marked `enabled:true` in `configs[]` remain available.